**The log has a runner registration key labeled "Initial key", but nobody on my team remembers making it. Where did it come from?**

A key with that label is minted automatically when a self-hosted Claude Code runner pool is created. In the Compliance API feed, the `claude_code_runner_pool_secret_minted` activity records the minting of a registration key, the key that runners present to join the pool. Its optional `label` field holds the label the key was minted with, and the automatic one carries "Initial key". To match it to the pool's creation, find the `claude_code_runner_pool_created` activity with the same `runner_pool_id`.